Whoever first built a garden centre's plant-delivery form liked spelling out every option, including one saying that the typed reply from Claude should arrive whole rather than in pieces. Those calls now break under version 1.x of the `anthropic` Python SDK, because `parse()`, the helper that returns structured output, no longer has a `stream` argument. This holds for `messages.parse()` and for `beta.messages.parse()`.

For a call that passed `stream=False`, the whole fix is one deletion:

```python
# 0.x
result = client.messages.parse(..., output_format=Order, stream=False)

# 1.x
result = client.messages.parse(..., output_format=Order)
```

`Order`, the form's Pydantic model, stays as `output_format`, since the helper still takes a class there. Calls with `stream=True` are a different case: the argument never streamed, and they migrate to `client.messages.stream(..., output_format=Order)`.